**Q: I've got listing working in the Deal Desk app. The "New Session" modal is next, and it looks like a lot. What does that call need to connect?**

TODO 2 of the Deal Desk Managed Agents workshop, in `app/api/sessions/route.ts`, is the largest of the seven, and the starter README calls it "the big one." The modal POSTs to that route, and your handler calls `client.beta.sessions.create()`. The call ties together the agent, the sandboxed environment, and the memory and file mounts. The vault, which holds the MCP credentials, is included only when the modal's MCP toggle is on. In that case you add this parameter:

```ts
vault_ids: [ids.vault]
```

With the MCP toggle off, the session is created without the vault.